**Comparison: cashflow forecasting and commitment pacing in Chronograph LP**

Chronograph LP, a plugin in the Claude marketplace, gives private capital LP teams portfolio monitoring and analytics on their Chronograph data. LP stands for limited partner, the investor in a fund. The plugin's listing names four areas: cashflow forecasting, commitment pacing, look-through exposure scans and prep for meetings with the GP, the fund manager. The first two both involve modeling cashflows, but they answer different questions.

| | `chronograph-cashflow-forecast` | `chronograph-commitment-pacing-planner` |
|---|---|---|
| Task | It forecasts LP-level private capital cashflows. | It plans forward fund commitments. |
| Focus | It looks at existing portfolios. | It aims to reach and hold a target private capital allocation. |
| Data | It uses Chronograph MCP data. | It uses Chronograph portfolio data. |
| Model | It applies a Takahashi-Alexander style model. | It applies a cashflow-projection model. |

The forecast starts from what the investor already holds. An LP team that wants to see the projected cashflows of its present portfolio turns to `chronograph-cashflow-forecast`, which works at the level of the LP.

The planner starts from a goal. When a team has set a target allocation to private capital and needs to work out the fund commitments that would get it there and keep it there, the fitting component is `chronograph-commitment-pacing-planner`.

The listing describes the two models in different words. It attaches the phrase "Takahashi-Alexander style model" to the forecast and the phrase "cashflow-projection model" to the pacing planner.